**`initial_events` and `agent_with_overrides` in Claude Managed Agents**

`initial_events` and `agent_with_overrides` are two optional features of the Claude Managed Agents session-create body (`POST /v1/sessions`). `initial_events` holds up to 50 `user.message` or `user.define_outcome` events; with it, the session is created already `running` and no separate send is needed. `agent_with_overrides` is a form of the `agent` field that swaps `model`, `system`, `tools`, `mcp_servers` or `skills` for that one session without creating a new agent version.

```json
"agent": {"type":"agent_with_overrides","id":"...","model":{...}}
```